A developer who wants a Claude app to cost less but has no eval for scoring quality should begin with caching. Trimming the input comes second and agent-loop hygiene third. After those, attention turns to output, then to batch, then to the effort setting, and only at the very end to changing the model. This sequence is the no-eval cost checklist, used in place of the eval-driven cost-reduction search.